The Zoho Show plugin, according to its listing in the Claude marketplace, connects Claude to Zoho Show so that a presentation can be built from a description alone. The user says what they need, and the listing states that the deck "comes together with slides, text, shapes, themes, and layouts", all of it without the user leaving the chat.